**Cyber Verification Program approval came through and our AWS account is linked, yet nothing seems different when we call Claude. What did we miss?**

Check the access levels. The Cyber Verification Program, an Anthropic program that gives approved organizations more access, has access levels that you turn on for each linked AWS account or Google Cloud project.

Once your organization is approved, open the program's page in the Verification Portal and turn them on under **Access on linked accounts**. The portal can ask for billing details first. If you've already done this, allow for a delay, since a change can take some time to reach the account.

With Enterprise Frontier Safeguards (EFS), some platforms need different steps, so read "Use the Cyber Verification Program with Enterprise Frontier Safeguards" before you begin.